One Haiku model, `claude-haiku-5-5`, lets a developer set how many tokens Claude spends on a response. Four Sonnet models do: `claude-sonnet-4-6`, `claude-sonnet-5`, `claude-sonnet-5-5` and `claude-sonnet-5-6`. So do seven Opus models (`claude-opus-4-5-20251101`, `claude-opus-4-6`, `claude-opus-4-7`, `claude-opus-4-8`, `claude-opus-5`, `claude-opus-5-5`, `claude-opus-5-6`), four Mythos models (`claude-mythos-preview`, `claude-mythos-5`, `claude-mythos-5-1`, `claude-mythos-5-2`) and three Fable models (`claude-fable-5`, `claude-fable-5-1`, `claude-fable-5-2`). Together these IDs are the models that support the effort parameter on Claude Platform.